An IT lead at an architecture practice, Ngozi re-enabled a disabled Claude API key and wants to note which user and workspace it is tied to. She has the response in front of her but several fields are nested objects.

The example `APIKey` object from the Claude API's Enable API Key endpoint (`POST /v1/organizations/api_keys/{api_key_id}/enable`) shows their shapes:

```json
{
  "id": "apikey_01BcDeFgHjKmNpQrStUvWxYz",
  "created_by": {
    "id": "user_01WxYzAbCdEfGhJkMnPqRsTu",
    "type": "user"
  },
  "key_type": "user",
  "principal": {
    "type": "user_actor",
    "user_id": "user_01WxYzAbCdEfGhJkMnPqRsTu"
  },
  "scope": {
    "type": "workspace",
    "workspace_id": "wrkspc_01AbCdEfGhJkLmNpQrStUvWx"
  }
}
```

In this excerpt the key's `id` begins with `apikey_` and `key_type` is `"user"`. Both `created_by` and `principal` point to a `user_` ID, with types `user` and `user_actor` respectively, while `scope` has type `workspace` and a `workspace_id` starting with `wrkspc_`. Ngozi copies the user ID and workspace ID from those fields.